`thinking: {"type": "disabled"}` was rejected with a 400 error on Claude Opus 5.5 (`claude-opus-5-5`) from its launch on September 22, 2026, because thinking can't be turned off on that model. The opposite setting failed in the same way. Both of these forms returned a 400:

```
thinking: {"type": "disabled"}
thinking: {"type": "enabled", ...}
```

Omit the `thinking` field from the request, and set how deeply Claude Opus 5.5 thinks with the effort parameter.